An Admin API key will not work for reading or changing the service accounts that are members of a workspace through the Claude API. The credential these calls demand is an OAuth access token with the `org:admin` scope, and no operation in the group is exempt. That requirement belongs to the five Service Account Workspace Member endpoints in the beta organization API: List, Create, Get, Update and Delete.